The help desk at Omar's engineering consultancy answers the same questions every week about who owns which process and where documents live. He would like colleagues to put those questions to Claude, and he has started drafting instructions for it from scratch.

Claude Desktop on third-party platforms (3P) offers one ready to add. Managed projects, available in version 20.10192.0 or later, are projects that an administrator adds to every user's projects. In the in-app configuration window, Omar opens the **Add** menu of **Managed projects** and chooses **Ask your org**.

In that project, Claude answers questions about the organization from the connectors that the user has on, so the answers depend on each colleague's active connectors. Omar updates devices first, because an earlier version doesn't recognize the `managedProjects` key. Each user gets their own copy under **Projects**.